It is late, and Lena, an on-call engineer, wants to look at one stored service login in Claude Tag from her terminal without writing a program.

One curl command against the beta Get Bundle Credential endpoint of the Claude API does it. She sets `BUNDLE_ID` to the Bundle's identifier (it starts with `capp_`), `CREDENTIAL_ID` to the credential's identifier (it starts with `apc_`) and `ANTHROPIC_API_KEY` to her key, which is sent as a bearer token:

```bash
curl https://api.anthropic.com/v1/organizations/claude_tag/bundles/$BUNDLE_ID/credentials/$CREDENTIAL_ID \
    -H 'anthropic-version: 2026-10-21' \
    -H 'anthropic-beta: experimental-claude-tag-2026-10-21' \
    -H "Authorization: Bearer $ANTHROPIC_API_KEY"
```

The reply describes the credential, which is a secret the Bundle holds for an outside service, and leaves the secret value out.